**Worked example: normalizing one year of EBITDA**

This hypothetical case applies the datapack-builder skill from the investment-banking plugin in Anthropic's financial-services GitHub repository. The skill lists six common adjustments to EBITDA (earnings before interest, taxes, depreciation and amortization): restructuring charges, stock-based compensation, acquisition-related costs, legal settlements and litigation, asset sales or impairments, and related party adjustments. Three of them arise here. The figures are invented and in millions, and reported EBITDA is $20.0.

**Acquisition costs.** The company paid $1.0 in transaction fees and $0.5 in integration costs, and it spends a further $0.4 on ongoing integration investments. The skill adds back the first two, each documented by type with a citation, and not the ongoing investments. Adjustment: $1.5.

**Asset sale.** Reported EBITDA includes a $2.0 gain from selling an idle building. Gains and losses on asset sales are excluded from operating EBITDA. Adjustment: $(2.0). The notes record what was sold and why. Had the building generated operating income, revenue would be adjusted too. An impairment would be removed only if truly non-recurring.

**Related parties.** Rent paid to the owner is $1.2 against a market rate of $0.9, and $0.1 of personal expenses run through the business. Above-market related party expenses, such as rent and management fees, are normalized to market with supporting documentation and a recorded market rate comparison, and personal expenses are removed. Adjustment: $0.4.

Adjusted EBITDA comes to $19.9. The skill's documentation checks then require a rationale for every adjustment, citations by page number, URL or data source reference, and clearly stated, reasonable assumptions. The filename must carry the company name and date, following CompanyName_DataPack_YYYY-MM-DD.xlsx.